**For a given role, I need to know which models were allowed and whether effort was capped. Is that in the Compliance API activity data?**

It appears in `org_model_default_updated` activities from `GET /v1/compliance/activities`, inside the optional `model_access` array. That array lists the per-model access overrides set for the principal, meaning the organization or role the record applies to. Each entry has:

- `api_name`: the model the decision concerns.
- `enabled`: whether members with that principal can select the model.
- `max_effort_level`: optional, the top effort level members can choose for that model if a cap exists.

With no overrides configured, `model_access` is absent from the record, so your code shouldn't assume the key exists.